An engineering director at a furniture retailer learns that her developers now run several Claude Code instances each. She used to rely on people watching their own terminal, and she asks how rules get applied and who answers for a change when that much is happening at once.

With parallel sessions, which are full Claude Code instances working separate tasks in their own Git worktrees, more sessions means more output. For that reason the controls have to come from configuration in the repo. Hooks and permission settings placed there apply to all sessions. On accountability, what a session does is logged and attributed to the engineer who ran it. The director has her team express its controls as hooks and permission settings in the repository, which covers each session an engineer starts.